Two cleanup jobs run when Dalia, a data engineer, quits Claude Code. The one she configured herself allows 5 seconds. The other came with a plugin and allows 30 seconds, yet it gets stopped well before that.

Both jobs are SessionEnd hooks, and Claude Code runs them within a time budget. The default budget is 1.5 seconds. Claude Code automatically raises it to the highest per-hook `timeout` configured in settings files, up to 60 seconds. Timeouts on plugin-provided hooks do not raise the budget, so Dalia's budget is the 5 seconds from her own hook, and the plugin's 30 seconds doesn't count.

To give the plugin's hook room, she overrides the budget in milliseconds before launching:

```bash
export CLAUDE_CODE_SESSIONEND_HOOKS_TIMEOUT_MS="30000"
claude
```